**`SDKToolUseSummaryMessage` in the TypeScript Agent SDK**

`SDKToolUseSummaryMessage` is a summary of tool usage in a conversation. The TypeScript Agent SDK identifies it by `type: "tool_use_summary"`, and the type has no `subtype` field. The `summary` field is a string and `preceding_tool_use_ids` is an array of strings. It also carries `uuid` and `session_id`, and none of its fields is optional.

```typescript
type SDKToolUseSummaryMessage = {
  type: "tool_use_summary";
  summary: string;
  preceding_tool_use_ids: string[];
  uuid: UUID;
  session_id: string;
};
```